**A weather assistant that gains calendar tools in Python**

An assistant on the Claude Messages API has only `get_weather`, and the user asks about meetings. The weather tool can stay in `tools` untouched while a calendar MCP connector server is listed in `mcp_servers` and its toolset is switched on by a system message that follows the user's turn. Because the feature is in beta and needs two beta headers, the Python call is `client.beta.messages.create`, shown here with `claude-opus-5-6`.

```python
client = anthropic.Anthropic()

get_weather = {
    "name": "get_weather",
    "description": "Get the current weather for a location.",
    "input_schema": {
        "type": "object",
        "properties": {"location": {"type": "string", "description": "City name"}},
        "required": ["location"],
    },
}

add_calendar = {
    "role": "system",
    "content": [
        {
            "type": "tool_addition",
            "tool": {
                "type": "tool_definition",
                "definition": {"type": "mcp_toolset", "mcp_server_name": "calendar"},
            },
        },
    ],
}

response = client.beta.messages.create(
    model="claude-opus-5-6",
    max_tokens=1024,
    betas=["inline-tools-2026-09-15", "mcp-client-2026-09-15"],
    mcp_servers=[
        {
            "type": "url",
            "url": "https://mcp.example.com/calendar",
            "name": "calendar",
            "authorization_token": "YOUR_TOKEN",
        },
    ],
    tools=[get_weather],
    messages=[
        {"role": "user", "content": "Which meetings do I have this week?"},
        add_calendar,
    ],
)
```